A warning line in the Claude Code chat, paired with a turn that has ended, can come from a prompt-based hook (`type: "prompt"`), in which a Claude model delivers a JSON verdict. The text of the line is the verdict's `reason`, and the trigger is `"ok": false`. Three events that respond to a rejection this way are `UserPromptExpansion`, `UserPromptSubmit` and `PostToolBatch`.